**Q: One of our workspaces needs different rate limits from the rest of the organization. Is there an API call for that?**

Yes. The Claude API's Set Workspace Rate Limits endpoint does this:

```
POST /v1/organizations/workspaces/{workspace_id}/rate_limits/{rate_limit_id}
```

Each call sets or clears overrides for one rate-limit group in one workspace. An override is a workspace-level value for a limiter type such as `requests_per_minute`. You send a `limits` array in which an integer `value` sets an override and `null` clears it. The override cannot raise what the organization allows: a value above the organization's limit is stored, but the lower of the two is enforced. Expect a change to take effect within about an hour.